**We run everything from one workspace under Legacy ZDR, which doesn't cover Claude Opus 5.6. My plan is to enable retention there and carry on. Any catch?**

There is one: the setting covers the whole workspace. Enabling 30-day retention for a workspace and calling `claude-opus-5-6` from it is the right workaround when Legacy ZDR (any zero data retention arrangement other than Enterprise Frontier Safeguards ZDR) doesn't cover the model. In a single-workspace setup, though, every workload in that workspace comes under the setting.

If anything you run needs Legacy ZDR, split the work in two. Call Claude Opus 5.6 from a workspace with 30-day retention enabled. Keep the Legacy ZDR workloads in another workspace, on a model that doesn't require retention.